"We chose the automatic setting, so why is it waiting for us?" An engineer at a furniture retailer asks this when the agent that reorganizes product-photo folders halts on one step and goes no further.

Claude Managed Agents gives a tool call `evaluated_permission: "ask"` in two cases: the permission policy is `always_ask`, or the policy is `auto` and no determination was reached. An agent created with `permission_policy: { type: "auto" }` can therefore still pause, and the call stays paused until the client sends its decision.

The retailer's TypeScript event loop checks `event.evaluated_permission === "ask"` on `agent.tool_use` and `agent.mcp_tool_use` events, then replies through `client.beta.sessions.events.send` with a `user.tool_confirmation` event. That event sets `tool_use_id` to `event.id` and `result` to `"allow"` or `"deny"`. When nobody is watching the run, the answer is `"deny"`. Allowing every paused call is never the right fix.